**Q: I've used plenty of issue trackers and always look for the metadata column first. Which fields does Canopy's issue panel put there?**

In the Canopy build plan (`prompts/canopy/BUILD_PLAN.md`, from Anthropic's archived riv2025-long-horizon-coding-agent-demo repository), the issue detail panel has a 200px sidebar on its right side. Its fields are Assignee, Reporter (usually read-only), Priority, Labels, Sprint, Epic, Story Points, Due Date, Components and Time Tracking. Time Tracking holds an estimate such as "2h" or "1d", time spent such as "3h 30m", and a log work button. A custom fields section appears if any custom fields are defined, and the created and updated timestamps sit at the bottom.